A data engineer is deciding whether his agent will find the command-line tools it needs inside its sandbox, and how much plumbing he would have to write himself. In Anthropic's claude-quickstarts docker-memory demo, the container image is `python:3.12-slim` with the `anthropic` SDK at 1.9.0 or later, plus `rg`, `git`, `curl` and `jq`.

The plumbing is small. The container's `worker.py` pulls the sessions token out of the per-session secret it was given and calls `EnvironmentWorker.handle_item()` from the Python SDK. That one call covers the memory download and sync, tool dispatch, the lease heartbeat, and a force-stop on exit. Both pieces sit in the demo's directory as `Dockerfile` and `worker.py`, so he can read them to see what the agent has to work with.